`ThinkingConfig` controls extended thinking in the Python Agent SDK. It is a union of three `TypedDict` variants that differ by their `type` value. `ThinkingConfigAdaptive` uses `"adaptive"`, and Claude adaptively decides when to think. `ThinkingConfigEnabled` uses `"enabled"` and requires an integer `budget_tokens`, which gives thinking a specific token budget. `ThinkingConfigDisabled` uses `"disabled"` and turns thinking off, but only where the model and provider allow it.

```python
ThinkingConfig = ThinkingConfigAdaptive | ThinkingConfigEnabled | ThinkingConfigDisabled
```